**Writing a setup checklist for our agent project. Does gating tool calls with approvals in Claude Managed Agents need any special request header?**

Yes, add `managed-agents-2026-04-01` to the checklist. Requests that use permission policies, the Claude Managed Agents settings that control which agent toolset, MCP and custom tool calls can run, must carry that value as a beta header. The requirement comes from the feature's status: permission policies are in beta on every model, so no choice of model removes it. Beta headers are the mechanism Claude Platform uses to give you access to experimental features and new model capabilities before they become part of the standard API. The header applies whether your tools use `auto`, `always_ask` or `always_allow`.